**Tool Reference: The 24 Tools of Fundraise Up for Organizations**

Fundraise Up for Organizations, a plugin listed in the Claude marketplace under the tagline "Turn your fundraising data into actionable insights, right in your AI chat," can be added to Claude and comes with 24 tools. Of these, 21 have names that start with `get_`, and the other three start with `search_`. Grouped by name, they fall into the families below.

*Sets of three.* Donations, recurring plans and supporters each have a tool named in the singular, one named in the plural and one ending in `_stats`:

- Donations: `get_donation`, `get_donations`, `get_donations_stats`
- Recurring plans: `get_recurring_plan`, `get_recurring_plans`, `get_recurring_plans_stats`
- Supporters: `get_supporter`, `get_supporters`, `get_supporters_stats`

*Standalone get tools.* Two tools belong to no set: `get_campaign` and `get_company_info`.

*Insights.* The largest family has ten members, all sharing the prefix `get_insights_`:

- `get_insights_agentic_giving`
- `get_insights_breakdown`
- `get_insights_day_time`
- `get_insights_elements`
- `get_insights_fundraisers`
- `get_insights_performance`
- `get_insights_retention`
- `get_insights_timeseries`
- `get_insights_url`
- `get_insights_utm`

*Search.* The three search tools are `search_campaigns`, `search_designations` and `search_subaccounts`.

The arithmetic confirms the total. Nine tools in the sets of three, two standalone tools and ten insights tools make the 21 `get_` tools, and the three search tools bring the count to 24. Campaigns are the one subject named in both a search tool (`search_campaigns`) and a standalone get tool (`get_campaign`).